### When an update arrives during a slow status line run

Two events can overlap in Claude Code: the shell script configured under `statusLine` is still working through a slow run, and another update of the status bar is triggered. The earlier run is not left to finish in that case. Claude Code cancels the in-flight script. A script author should expect a long-running status line script to be stopped partway whenever the next update comes first, which is one more reason to keep it fast.